**`SendStreaming` and `LastMessage` in C#**

`thread.SendStreaming(...)` and `thread.LastMessage` work as a pair in the C# SDK's helper for Claude message threads (beta, header `message-threads-2026-08-12`). The first streams a turn, though the request leaves only once your code begins reading the stream. The second holds the completed response afterward.

```csharp
thread.SendStreaming(...)  // request goes out when reading starts
thread.LastMessage         // finished response
```

Refusals are the exception. After one, `LastMessage` keeps the prior turn's response, or nothing on a first turn, and the refusal has to be read from the stream's events.